Silicon validation, network operations, and claims processing are examples of problems that sit where software meets the physical world. One company that takes on such problems for its clients is UST, a digital transformation firm operating globally. Its customers include manufacturers, healthcare organizations, telecoms, and banks, and it both builds and runs technology for them, as described in its customer story on claude.com.